Among the Claude Platform customers that Anthropic has profiled is a large financial services company located in North America, which used Claude to generate federal tax explanations for people filing their returns. The company is Intuit, whose flagship product is TurboTax, and Anthropic's case study of it carries those labels for product, size, industry and location.